Capacity planning at a car-wash chain has produced two questions about the containers that link Claude to the private loyalty-points MCP (Model Context Protocol) server. Can they run on a second machine for resilience? And can the same pair also carry a second, separate link for a test environment?

For MCP tunnels on Claude Platform, currently a research preview available on request, the answers are yes and no. The tunnel stack consists of two containers, cloudflared (the outbound connector) and the proxy (Anthropic's routing component). It can be replicated across hosts for availability, so the chain may run the same stack on both machines, attached to the same tunnel.

One stack serves exactly one tunnel, however. If the test environment is given a tunnel of its own, it needs a stack of its own as well.